Primary-key violations keep aborting an import job at a car-rental company. The job copies Claude activity records into a database, and the errors appear only after a network timeout forces it to run again. The developer suspects a pagination bug and is tempted to disable retries.

This is expected behavior for the Activity Feed of the Compliance API on Claude Platform. The feed should be treated as at-least-once: a correctly paginated traversal returns every activity at least once, with no promise of exactly once. A retry after a partial failure can re-deliver activities that are already stored.

Keep the retries and deduplicate on the activity `id` field:

```text
for activity in page.data:
  if activity.id is not already stored:
    store(activity)
```

A repeated `id` is then skipped instead of failing the import. The guarantee assumes correct pagination, so continue until `has_more` is `false`.